**Retrying a Snowflake SQL API submission safely**

Resubmitting a statement to the Snowflake SQL API v2 is not deduplicated automatically, since POST requests are not idempotent by default. For 24 hours, however, Snowflake can match a retry against an earlier attempt if both share an identifier. The snowflake-api skill in Anthropic's claude-tag-plugins repository advises sending that identifier, `requestId`, from the very first call and adding `retry=true` whenever the call is repeated:

```
POST /api/v2/statements?requestId=...&retry=true
```